Azure-native endpoints and authentication change how you reach Claude in Microsoft Foundry, but they leave the shape of the reply alone. A request to an endpoint of the form `https://{resource}.services.ai.azure.com/anthropic/v1/*` gets back a body laid out as on the Claude API, with the `usage` object included. The layout is the standard Claude API response format.